On a ski resort's operations screen, the agent summarizing lift inspection logs reads "busy" although no worker appears active, and it stays busy for a while after the batch completes. The developer suspects stale state.

Both readings are normal for Claude Managed Agents (beta). While a dynamic workflow run (many-piece work split across threads) is running, the session stays `running`, even when none of the run's threads is working. The only `session.status_idle` that can arrive then has `requires_action`, sent when no thread is working and one waits on your client.

After the run ends, the session usually stays `running` through the agent's turn on the ending notice. There are exceptions: a `requires_action` or `retries_exhausted` idle can come first, and an interrupt or the budget can hold the notice. To learn that the batch itself is over, watch for `workflow_run.status_ended`.